A toy maker publishes its packaging-copy plugin from a TypeScript script. The developer wants a simple guarantee: when the script makes one upload call, one request leaves the machine, so the error she logs describes everything that happened.

The SDK's default does not give her that. It resends failed requests by itself, and one call to the Claude Platform Plugins API can send the upload up to three times while her code sees only the last response.

The fix is to set `maxRetries` to `0` on the client that uploads. The setting's name depends on the SDK language:

| Language | Setting |
| --- | --- |
| TypeScript, PHP | `maxRetries` |
| Java | `.maxRetries()` |
| C# | `MaxRetries` |
| Go | `option.WithMaxRetries()` |
| Other SDK languages | `max_retries` |

With a value of `0`, each call sends exactly one request.